**Does a second host on an MCP tunnel have its own CA?**

*New to this. We added a host to our Claude Enterprise tunnel, and I'm listing certificate authorities for a security check. Should I expect a separate fingerprint for it?*

No. An added host uses the CA of its first host, so the first host's fingerprint covers both on your list. The added host still matters for one part of the check, though. Its proxy might be serving an older server certificate, for example when a CA replacement failed or isn't finished. In that case you add the old fingerprint from your records as well. The same goes if you returned to the old CA and the added host might still serve a certificate from the new one: list the new CA's fingerprint.